**Agent messages in the async tools example are not repeatable**

Agent messages printed by the Python async tools tutorial program for Claude Managed Agents (beta) change between runs in two ways: their wording differs, and so does their order. The program asks for a deploy, then asks for a release note while the `deploy` custom tool runs, and prints the text of each `agent.message` event. Running it a second time should not be expected to reproduce the first run's text.